**Pull request description: script the creation of our Claude CMEK key**

*What this adds.* This change adds one AWS CLI command and a policy file that together create an AWS KMS key for customer-managed encryption keys (CMEK), which lets Claude Platform or Claude Enterprise use a key we own.

```bash
aws kms create-key \
  --region us-east-2 \
  --description "Anthropic CMEK" \
  --key-usage ENCRYPT_DECRYPT \
  --policy file://key-policy.json
```

*Why this region.* The key may be in any AWS commercial region. I chose `us-east-2` because it offers the lowest latency.

*Alternatives considered.* The AWS KMS console can create the same key. We could also have taken one of our current KMS keys and replaced its key policy. I preferred a new key from a command we can review.

*What `key-policy.json` grants.*

| Principal | Actions |
|---|---|
| `arn:aws:iam::<AWS_ACCOUNT_ID>:root` (our account) | `kms:*` |
| `arn:aws:iam::915198916910:role/anthropic-cmek-client-us` (Anthropic) | `kms:Encrypt`, `kms:Decrypt`, `kms:DescribeKey` |

I copied the Anthropic role ARN from Anthropic's published documentation. Reviewers, please check it against the same place. An ARN passed along by email or chat must never be used.

*To run it.* The operator needs `kms:CreateKey` and `kms:PutKeyPolicy`. They also need our Anthropic organization ID for the policy file, written as the UUID with no `org_` in front.

*Afterward.* Take `KeyMetadata.Arn` from the command's output and pass it to the person who will add the key in Claude.